"Nothing was saved" alone leaves out the reason analytics are absent, so a review explains it in one of two fixed lines and nowhere else. A failed security search gets: "[platform]'s risk and stress-test analytics aren't in this review: its security search failed, so no position could be keyed and nothing was saved." A save the advisor didn't agree to gets: "[platform]'s risk and stress-test analytics aren't in this review: they run only on a saved portfolio, and nothing was saved there without your OK." Claude is told to say them verbatim, replacing the write report, by the portfolio-rebalance-review skill in Anthropic's Claude for Financial Advisors plugin.